**Sent Claude the wrong task in Slack. How do I halt it?**

In a channel thread, find the working indicator at the bottom of the thread and select **Stop** on it. That indicator appears once Claude Tag, which is Claude working in your Slack workspace, has picked up the task, and **Stop** interrupts Claude. The button isn't available in a DM, which shows only an "is thinking…" line with no **Stop** control. If you are searching a DM for the button, you haven't overlooked it, because it is offered in channel threads and is absent there.